A freelance consultant wants to give a client a web address for trying out a research agent. He has no servers of his own and no wish to maintain one.

The Tier 2 deployment in Anthropic's claude-cookbooks repository fits this case. It runs the cookbook's research agent on Modal, using `modal.Sandbox` to run the container. The image is built from `hosting/Dockerfile`, the same image used by the local Docker tier and the Kubernetes tier, so he does not need a separate build for Modal.

According to the cookbook, this setup gives a public HTTPS URL, scale-to-zero and no infrastructure to manage. To get the URL, he completes the Modal prerequisites and then runs the deploy script from `claude_agent_sdk/`:

```bash
cd claude_agent_sdk/
python hosting/modal/modal_app.py
```